**Q: Just applied the values change with the new token Secret, and one new pod is up. Can I call it done? (Claude Enterprise MCP tunnel, Helm.)**

Not yet. Wait for two conditions: no old pod is left, and every new pod is Ready. For these pods, Ready means connected to Anthropic.

You should also have the previous Secret name written down. Record it from `tunnel.connectTokenSecret` in your values before you overwrite it, because it is your recovery path. If the pods on the new Secret don't become Ready, keep the old connect token active, set `tunnel.connectTokenSecret` back to the old name, and apply that change. Don't ask the Owner to revoke the old token at this stage, since revoking it disconnects any install that still uses it.